**Isn't `version` mandatory when updating a Managed Agents agent? I saw code without it and assumed it was a bug.**

It's optional. In Claude Managed Agents (beta), an update with no `version` applies unconditionally, whatever version the agent is at. In Python:

```python
unconditional_agent = client.beta.agents.update(
    agent.id,
    description="Writes and reviews code.",
)
```

This style fits a declarative apply loop that owns the agent, such as a CI job syncing checked-in agent definitions.

The risk shows up with more than one writer. If two concurrent updates set the same field or the same `metadata` key, the later value is kept and neither caller receives an error, so the lost write goes unnoticed. For interactive callers, supplying `version` is the recommended default, since a stale version then returns a 409.